A platform architect who already has merge rights in one area of the Model Context Protocol (MCP) project wants a say in the direction of the protocol as a whole. He has been searching for an application form for the group that makes final decisions.

Under the contributor ladder in SEP-2148, created on 2026-01-15, that group is the Core Maintainers, and entry is by invitation. A Core Maintainer provides technical leadership and protocol stewardship, and the role carries final decision authority and governance participation. The invitation comes after sustained contribution as a Maintainer, the area-steward role he holds now.

His route is therefore to keep contributing as a Maintainer over a sustained period. Appointing Core Maintainers is a privilege of the Lead Maintainer role. SEP-2148 is Final and kept as a historical record of the accepted design, so changes made afterward are not reflected in it.